The training lead in a corporate legal department has to brief her colleagues on a possible AI rollout. She needs reading that explains the options, shows what peers have done, and says something about introducing the tools to a team.

Anthropic's guide "Claude for the legal industry" is organized around those three needs. According to its foreword, the guide walks through each Claude product, offers customer examples from across the legal industry, and shares tips on how to roll out Claude inside an organization. The products the foreword names for legal teams and law firms are Claude, Claude Cowork and Claude for Microsoft 365. She can draw on the product walkthroughs for the options, the customer examples for peer experience, and the rollout tips for her plan.